A developer at a small publishing house sends long manuscripts to Claude for chapter summaries, and some replies seem to end abruptly. Her workaround is a script that checks whether the last character is a period, which misfires constantly. She wants the API itself to tell her why the reply ended.

The Anthropic Python SDK already reports this. The message object that `client.messages.create(...)` returns has a `stop_reason` attribute, which says why Claude stopped sampling, meaning why it stopped generating text.

```python
import anthropic

client = anthropic.Anthropic()  # reads ANTHROPIC_API_KEY from the environment
message = client.messages.create(
    model="claude-haiku-4-5",
    max_tokens=4096,
    messages=[{"role": "user", "content": "Summarize each chapter of this manuscript: ..."}],
)
print(message.stop_reason)
```

The model in this example, Claude Haiku 4.5 (`claude-haiku-4-5`), is a legacy model. When the printed value is `max_tokens`, the reply hit the output limit set in the request, and she can drop her punctuation check.